**Q: Could you show a concrete allowlist for a Claude directory connector and which MCP App links it lets through?**

Suppose the **Allowed link URIs** field of your Connectors Directory listing contains:

```text
https://example.com
https://docs.example.com
example-app
```

When a `ui/open-link` request from your MCP App follows a real user gesture, these open immediately:

* `https://example.com/pricing`
* `https://docs.example.com/getting-started?ref=claude`
* `example-app://open/project/123`, except in Claude Desktop, which doesn't open custom-scheme links

Claude still shows the **Open external link** confirmation modal for these:

* `https://blog.example.com`, since that subdomain isn't listed
* `http://example.com`, since it isn't HTTPS
* `https://example.com.attacker.net`, since the hostname is different